**Q: What kind of company is Delivery Hero, the one in the Claude customer case study?**

Delivery Hero connects customers with restaurants, grocery stores and shops through local brands, and it operates in about 65 countries. According to the Claude customer case study "How Delivery Hero's agent merges 100+ pull requests a day with Claude," the company was founded in 2011 and has since brought local delivery leaders into a global group of brands that processes over 11 million orders daily. The case study is filed under the Claude Platform. It lists Delivery Hero's industry as software, its company size as large, its location as EMEA (Europe, the Middle East and Africa), and its partner as Google.